# Questions and Answers on the Beta Connector Requests API

**What is the API for?**
It is the part of the Claude platform through which an organization lists, retrieves, approves and denies the requests that its members make for directory connectors. The API is in beta, and its paths begin with `/v1/organizations/connector_requests`.

**How is a single request identified?**
It is identified by the connector's `directory_connector_id`. Get Connector Request uses that value to fetch the organization's Connector Request for one directory connector:

```
GET /v1/organizations/connector_requests/{directory_connector_id}
```

**Which call shows the people behind a request?**
List Connector Request Requesters adds `/requesters` to the same path. It lists the members who asked for that one connector. The entries run from newest to oldest, and each request gets its own entry.

```
GET /v1/organizations/connector_requests/{directory_connector_id}/requesters
```

**What can `BetaConnectorRequestResolvedBy` be?**
The type has two alternatives, which are defined as follows:

```
BetaConnectorRequestResolvedBy = BetaConnectorUserActor or BetaConnectorAPIActor
```

**What happens when there are too many requests to read?**
The API has an HTTP 400 error for this case, `too_many_connector_requests`, whose details are a `BetaTooManyConnectorRequestsErrorDetails` object. It means that more connector requests exist than the endpoint can read in one call. Sending the call again will not help. If a filter can narrow the call, the error message says which one.